**Q: My lab has always clustered and hand-labeled every dataset. A colleague says mapping to a reference only buys you speed. Is speed really the only argument?**

No, speed is one of four. The scvi-tools skill in Anthropic's bio-research plugin (knowledge-work-plugins repository) has a label transfer reference that lists when to use reference mapping, meaning predicting cell types in new data with a model trained on an annotated reference. It recommends the method for annotating a new dataset with an existing atlas and for keeping annotation consistent across multiple studies. Speed comes third, since there is no need to re-cluster and manually annotate. The fourth is quality, because the predictions draw on expert-curated reference annotations.